"I never said what color I wanted," a forestry consultant realizes after asking Claude for slides on replanting a hillside. What should sit behind the text, and what colors should the deck use?

The pptx skill in Anthropic's anthropics/skills GitHub repository, which holds Claude's instructions for PowerPoint work, covers this case. When no background is specified, Claude is to use white (`FFFFFF`) or the user's brand palette. It should not default to cream or beige, and the skill names warm-neutral hex color codes to avoid as defaults: `F5F5DC`, `FAF0E6`, `FAEBD7` and `FFF8E1`.

A second rule concerns the palette as a whole: don't default to blue, and pick colors that reflect the specific topic. For the consultant, that means a white background or her firm's brand colors, with a palette chosen to suit the subject of replanting.